A person who wants to reach their live Salesloft data from directly inside Claude can do so through an entry on the Claude marketplace. That entry is named Salesloft, and its address is claude.com/marketplace/plugins/salesloft. It sums up its purpose in one line: "Query live data about deals, engagement, and pipeline".